**Frequently asked questions: the first hour of building an eval for a Claude app**

An eval feeds input examples to a Claude-powered application, runs the app on each one and grades every output.

**Our bookstore app tags reviews by sentiment, writes blurbs and runs an agent that answers stock questions. Can one eval cover all three?**
No. Give each eval a single flow, and begin with the feature whose score you need soonest. A classifier, a summarizer and an agent loop take different inputs and call for different grading, so a grand unified benchmark across them is the wrong target.

**Once we pick the review tagger, what exactly do we run?**
Run its entry point, meaning the function, endpoint or script that accepts a user input and returns the output you care about. For that flow, this is "the app". Read its code until you can name the model, the provider, the system prompt, the tools and the shape of the output.

**Why does the provider matter so early?**
All code in the runner has to use the client class and model-ID format of the provider that the app calls: the first-party Anthropic API, Claude Platform on AWS, Amazon Bedrock, Vertex AI or Foundry. A judge call, in which a model grades an output, follows the same rule. If the tagger calls Foundry, the judge is written for Foundry too.

**Is there a standard format for a test case?**
There is no schema to impose. A case holds whatever the entry point consumes. Often that is only a prompt string, which may be all the review tagger needs. Find out what a real request carries and let the case match it.